Hook selection is step 4 of the compose-outreach skill in the Common Room plugin. A hook is the signal a message is built from, and the skill has Claude pick the 1–3 strongest. Three criteria rank them: recency (the last 7–14 days), specificity, and relevance to what the user's product delivers. Specific means a concrete action the target took, such as a community question or a new hire wave. "I noticed you're a customer" and an industry trend are given as examples that don't qualify.